**Q: I'm new to managing subsidiaries, so forgive the basic question: why would I need a tracker for this, and is the Claude one some big system I have to set up?**

The reason is variety. Annual reports, franchise taxes, Statements of Information and biennial filings follow a different schedule for every entity in every state, and each carries its own consequences for a missed deadline. The entity-compliance skill in Anthropic's corporate-legal plugin (anthropics/claude-for-legal) exists to keep track of what is due, when, and for which entity.

It is not a big system. The skill is lightweight by design: a single YAML tracker file that you own. Claude updates the file on command, and you export it when you need to share it with someone.